End customers, meaning your company's own customers, who aren't eligible for zero data retention (ZDR) may still use the models that your Platform Zero Data Retention terms cover. On Claude Models on Google Cloud (Google managed), their requests belong in a new Google Cloud project. Three things apply to that project: it satisfies the 30-day data retention requirement for each model it uses, your Anthropic account team is asked to keep ZDR off it, and it stays unlinked in the Verification Portal until the account team's confirmation arrives.